**Q: Am I right that the Snowflake SQL API sends even integers and booleans back in quotes?**

You are. According to the snowflake-api skill's reference in Anthropic's claude-tag-plugins repository, cells in the `data[]` array of a Snowflake SQL API v2 response are JSON strings whatever the column type. Columns of type `fixed` or `real` give numeric strings such as `"42"` or `"3.14"`, `binary` gives a hex string, and `boolean` gives `"true"` or `"false"`. Values of type `variant`, `object` or `array` are JSON packed into a string, so they need parsing again, for instance with a second `jq` pass.

NULL is the exception: it arrives as JSON `null`, unless the request set `nullable=false`, which turns it into the string `"null"`.